**Which field in `marketplace.json` takes the access token for our private repo? I'd like to set it once so nobody has to log in.**

There isn't one. The `marketplace.json` format has no token field, and Claude Code holds no git token of its own either. Each time a user adds your marketplace, installs from it, or updates it, Claude Code invokes `git` locally with interactive prompts disabled, and authentication succeeds only through credentials already present on that machine. So each user needs working access beforehand, such as an SSH key usable without a passphrase prompt or a stored HTTPS credential. On a Team or Enterprise plan, distributing through **Organization settings** on claude.ai avoids users' git credentials altogether.